**Making an asynchronous BigQuery submission idempotent**

Idempotent job submission in the BigQuery REST API depends on the caller providing its own `jobId`. The field belongs in `jobReference`, next to `projectId` and `location`, and `jobReference` travels in the request body together with the job's `configuration`. The bigquery-api skill of claude-tag-plugins documents this behavior for the asynchronous submit endpoint shown here, with `{p}` as the project. The method's name is `jobs.insert`.

```
POST /projects/{p}/jobs
```